**I grade student posts on Padlet and then retype every score into Canvas. I assumed the Claude connector couldn't help with that part. Is that so?**

That assumption is mistaken. The Padlet connector for Claude lets you grade student submissions and then sync those grades to a connected learning management system (LMS). Canvas and Schoology are given as examples of such an LMS. The sync happens via LTI, and it applies to an LMS that is connected, so with Canvas connected the grades can reach it without being retyped by hand.